`cms_search_all` is the unified search tool of the CMS Coverage MCP connector. According to the Healthcare MCP Tool Reference in Anthropic's Prior Authorization Review Skill, it searches across three document types: NCDs (National Coverage Determinations), LCDs (Local Coverage Determinations) and Articles. The reference calls it a "Good starting point when document type is unknown."